**`enum`, `const`, `format`, and `pattern` in a stream**

`enum`, `const`, `format`, and `pattern` are JSON Schema keywords that constrain a string, and they also affect how Claude's JSON outputs (`output_config.format`) stream. A string that carries any of the four can arrive all at once instead of incrementally. Lists behave similarly: a list of strings or a list of numbers can be delivered whole.